**Q: We're curious whether our senior engineers use Claude Code more effectively than new hires. Claude Code's telemetry already knows how long people have been with us, right?**

Don't count on that. The Claude Code ROI guide in Anthropic's claude-code-monitoring-guide repository assumes that developer tenure data is available in your organization's analytics platform. Given that data, it suggests taking each developer's tool acceptance rate (accepted `claude_code.code_edit_tool.decision` events divided by all such events), correlating it with an experience category of junior, mid or senior, and tracking the rates over a 90-day window grouped by experience level. The pseudocode reads:

```
correlate(developerExperienceCategory, acceptanceRates)

timeSeriesAnalysis(acceptanceRates, timeWindow=90d, groupBy=experienceLevel)
```

The second line is meant to track progression over the onboarding timeline.